A two-person recruiting agency asks to see all its open deals. One attempt needs record numbers nobody has, and another returns an error about a missing field without saying which.

Both outcomes match the HubSpot notes in Anthropic's small-business plugin. `get_crm_objects` takes explicit object IDs only. A list or filter question such as "open deals" starts with `search_crm_objects` and filters, followed by `get_crm_objects` if full records are needed.

The error comes from `query_crm_data`, which has one required parameter, `sql`. It expects a HubSpot-dialect query: one object type per query, no JOINs, and `hs_object_id` as the id. Free text or any other parameter name fails with a raw "Missing required field" error that does not name the field. The notes say to call `tool_guidance` first and confirm property names with `search_properties`. For simple filters, `search_crm_objects` is the easier path.